# Perceived latency on the Claude API: streaming and thinking display

Latency work on the Claude API has two possible targets: the real duration of a request, and how long that duration seems to the person waiting. Streaming and thinking-display settings aim mostly at the second. They alter how the wait feels far more than they alter its length.

Streaming is the basic case. A response that is not streamed reaches the reader only when its last output is ready. With streaming on a user-facing request, the reader can begin as soon as the first visible output appears and keep reading while the remainder is generated.

Thinking complicates this. A Claude model that thinks before it answers can leave the opening seconds of a stream empty, so a streamed interface may still look idle. What flows to the client during that phase is governed by the `display` field on the thinking configuration.

Because these settings act on perception, they call for their own measurements. The primary one is the time until the user first sees anything at all. Two more belong next to it:

- **Time to first text**, meaning when the answer's own text begins.
- **Time to finish**, meaning when the response is complete.

The companions matter because a display setting can delay the answer itself. A change might put something on screen earlier while pushing the real text back, and the primary number alone would hide that cost.

An eval, a test of the application's output quality, is still required. Settings that appear cosmetic get no exemption from the check that every other latency lever must pass.